**Q: Which Claude models does the Lovable webinar focus on?**

Anthropic and Lovable's on-demand webinar "Building for production ready use-cases: How Lovable scales with Claude" covers Claude Opus 4.1 along with Sonnet's 1M context window, which was new when the session was listed. A context window is the amount of material a model can work with at once. Anthropic's webinar page claimed that Claude Opus 4.1 and Sonnet's 1M context window "provide unmatched performance for production coding tasks." That phrase is Anthropic's own claim about those two offerings, and it is the first item in the page's list of what viewers will learn.